A procurement analyst at a regional energy company is asked to shortlist vendors that understand both AI and heavy industry. She wants to know who is behind one of the names on her list and whether it has worked with operations like hers.

The name is IFS Nexus Black, which builds AI-powered software for companies in manufacturing, field service, energy, aerospace and defense. It brings together two things: AI specialists, and the industrial knowledge of IFS. IFS is a global software company with four decades of experience across manufacturing, energy, utilities, telecoms, construction and engineering, aerospace and defense. Energy appears on both lists, so her sector is one that IFS Nexus Black builds for and one where IFS has long experience. Anthropic's customer story on IFS Nexus Black describes these as industries where keeping planes in the air, power grids running and factory lines moving isn't negotiable.